**Two documents, one document, or none**

Counting what Anthropic downloads is a quick way to tell the key source modes of Claude Platform's Workload Identity Federation apart. Retrieving an OIDC discovery document first, then the public key set (JWKS) named by its `jwks_uri`, is `discovery` mode. Going straight to the JWKS at a registered `url` is `explicit_url` mode. Downloading nothing at all, and verifying JWT signatures with keys you provided, is `inline` mode. The choice is made at issuer registration through the `type` field of the `jwks` object.